**Why your organization can read a review item**

An item that Anthropic flagged for your organization to review is labeled with the type `safeguards_review` when you fetch it from the Claude API's beta Compliance API with `GET /v1/compliance/review/items/{item_id}`. The label explains why the item is readable, and other types of reason may appear in the future. The field of the `BetaComplianceReviewItem` object that holds this reason is `read_reason`.